Sycophancy, an AI model offering pleasing answers in place of true or helpful ones, can also be checked from outside the conversation. Anthropic, which develops Claude, suggests two such steps for users who suspect it. One is to cross-reference the information with trustworthy sources. The other is to take a step back from using AI and ask someone you trust. Like Anthropic's other suggested tactics against sycophancy, these two are not foolproof.